A developer's agent keeps giving wrong answers, and its final summaries are too vague to show where things break. Anthropic's article "Don't let infrastructure slow down your agent build" recounts a similar case from an engagement by its forward deployed engineers. The agent was getting cases wrong, and its summaries said only that some of the data wasn't available. The traces of its runs showed the cause: the tool fetching that data was failing on every call because an input key needed to be trimmed. Anthropic fixed it with one line of code. The article gives this as an example of how an observability platform, which stores agent transcripts, helped catch problems that would otherwise have been missed by letting the team drill down into the specific problem quickly.